A product manager has been invited to an agent-building session and worries that his rusty Python will hold up the room.

In Anthropic's Ship Your First Managed Agent workshop, he has nothing to type by hand, because Claude Code writes all of the code. For each part he pastes one prompt into Claude Code and then talks to the agent he just built. The prompts for the first three parts are:

```
get the agent online
```

```
give it a team of investigators
```

```
give it memory
```

The workshop allots 10 minutes to Part 1 (one agent), 15 minutes to Part 2 (multiagent) and 12 minutes to Part 3 (memory stores). For Part 1 he may also phrase the prompt in his own words.